**Microsoft Foundry as the provider for Claude Desktop on 3P**

Microsoft Foundry can serve inference for Claude Desktop on third-party (3P) mode. The app then sends conversation content only to the configured inference endpoint and stores it on the local device. Anthropic is still involved: under both Foundry hosting options, Hosted on Azure and Hosted on Anthropic, Anthropic operates the Claude models and handles conversation data as an independent processor for Microsoft. Use of Claude through Microsoft Foundry is subject to Anthropic's data use terms.